Which models can run in fast mode under Managed Agents (beta)? There are two, and their platform reach differs. On the Claude API, either Claude Opus 5.5 or Claude Opus 5 works. On Claude Models on Google Cloud (Anthropic managed), the choice narrows to Claude Opus 5.5. Opus 4.7 and Opus 4.8 no longer have fast mode and reject the request with an error. Because a bare model string runs at `standard` speed, the agent has to use the `model` object and include `speed: "fast"`.

```typescript
model: { id: "claude-opus-5-5", speed: "fast" }
```